# How to Set Up and Start the Clinical Trial Protocol Skill

The clinical-trial-protocol skill in Anthropic's anthropics/healthcare GitHub repository is a Claude Code skill that generates clinical trial protocols for medical devices or drugs. The steps below cover its Python packages, its templates and its opening menu.

**1. Install the Python packages.** The skill lists them as required for Step 2:

```bash
pip install -r requirements.txt
```

The two dependencies are scipy >= 1.11.0, used for statistical calculations, and numpy >= 1.24.0, used for numerical operations. Their purpose is accurate sample size calculation for clinical protocols.

**2. Check the template folder.** Any `.md` file in the skill's `assets/` directory counts as a reference template for protocol structure and content guidance. The skill detects the templates that are available there automatically and uses them dynamically.

**3. Invoke the skill and read the welcome message.** The skill stores its progress in waypoints, which are JSON and markdown files in the `waypoints/` directory. When `waypoints/intervention_metadata.json` already exists, the welcome message announces a protocol in progress and lists the intervention name, its type (device or drug), the completed steps and the next step.

**4. Pick a mode.** Claude is instructed to show the menu, then stop and wait for one of three answers:

- Option 1, Research Only, covers Steps 0-1 and sets `execution_mode = "research_only"`.
- Option 2, Full Protocol, covers Steps 0-5 and sets `execution_mode = "full_protocol"`.
- Option 3 exits with the message "No problem! Restart the skill anytime to continue."

**5. Restart after an interruption.** The skill is designed to resume from the last completed step when it is started again.